**Finding out what was trimmed from a long agent run**

Marta maintains a research agent that runs for dozens of turns. To check whether older material was dropped along the way, she compares token counts between calls by hand and guesses at the cause.

The beta Messages API (`POST /v1/messages`) reports this directly. The response field `context_management` describes the context management strategies applied during the request, and its `applied_edits` array lists each edit that was applied. Every entry has a `type` of either `"clear_tool_uses_20250919"`, which clears tool uses, or `"clear_thinking_20251015"`, which clears thinking turns.

`context_management` can be `null`, so Marta checks for that first. In Python, with the response JSON parsed into a dict named `response`:

```python
cm = response.get("context_management")
if cm:
    for edit in cm["applied_edits"]:
        print(edit["type"])
```